# Troubleshooting: 400 errors from `limited` networking in Claude Managed Agents

Two different 400 errors trace back to the `networking` field of a cloud environment in Claude Managed Agents (beta). An environment is the sandbox configuration that sessions reference by ID, and `limited` is the mode that restricts the sandbox's outbound access. Which request fails tells you which setting to change.

## The environment request fails

**Cause:** The config includes `packages`, the field that installs software before the agent uses the sandbox, while `allow_package_managers` is not `true`. Listing the registry hosts yourself in `allowed_hosts` does not satisfy this check, and the API still returns 400.

**Fix:** Turn the switch on, as in this Python SDK example.

```python
environment = client.beta.environments.create(
    name="data-analysis",
    config={
        "type": "cloud",
        "packages": {"pip": ["pandas"]},
        "networking": {"type": "limited", "allow_package_managers": True},
    },
)
```

## Session creation fails

**Cause:** The agent declares an MCP server on a host that `allowed_hosts` does not include, and `allow_mcp_servers` is `false`, which is its default. The check extends to any agent that this agent can delegate to, so inspect their MCP server declarations as well.

**Fix:** You have two options. Add the server's host to `allowed_hosts`, or set `allow_mcp_servers` to `true`, which permits outbound access to the MCP endpoints configured on the agent beyond whatever the list contains.

If you add the host, do not paste the server's URL. Entries in `allowed_hosts` are bare hostnames or wildcard patterns like `*.example.com`, without scheme, port or path. For a server on `mcp.example.com`, the entry is simply `"mcp.example.com"`.